Leila's travel-planning server passes its terminal tests, but her users work in Claude chats on the web and on their phones. She wants to try her itinerary instructions the way they will meet them.

To test skills over MCP as a connector, she adds the server as a custom connector, starts a new chat that loads skills, and asks Claude to use the skill. She allows it if Claude asks. Her server then receives `skills/get`, which each load from a connector needs.

The chat must qualify. Skills load on Pro, Max, Ultra, Team, and Enterprise plans, and Team and Enterprise organizations must turn skills on. They don't load outside the unified Claude experience that combines chat and Cowork, without a supported model, in most chats with **Auto** selected, or in organizations with a compliance setting such as HIPAA. Skills can take a day to show after a connector starts serving revision 2026-07-28.